**Zoom Phone backend: what does it connect to?**

Two things, according to the architecture in the phone skill of the partner-built Zoom plugin from Anthropic's knowledge-work-plugins repository. One branch of the backend API layer goes to the Zoom Phone REST APIs, which the skill lists as covering call history, call handling and contacts. The other branch is a webhook endpoint for `phone.*` events. Upstream of the backend sits the CRM web app, which connects to this layer while the OAuth token remains on the server only.